**Q: My HTML report from a WSL session has empty charts in Claude Desktop's Browser pane, and a notice says that scripts don't run. Is that a permanent limit of remote previews?**

No. HTML previews in SSH and WSL sessions of the Code tab didn't run scripts before Claude Desktop v4.23118.0, so an old version is the first thing to rule out. Work through these steps in order:

1. Update Desktop and open the file again.
2. If Desktop is up to date and the notice stays, restart Desktop.
3. If the notice still stays, scripts may be off for your organization, so ask your administrator.

Should you close the notice and need to reread it, open the file again to bring it back.